`shared/voice-profile.md` is the shared voice profile in Anthropic's Small Business plugin. The plugin's skill authoring reference requires that any built skill drafting something in the owner's name, whether an email, post, reply or letter, read this profile first in its draft step. From a `SKILL.md`, the link is written as the two-levels-up path to `shared/voice-profile.md`. The new skill is also added to that file's reader table, so a correction the owner makes once holds everywhere.